The message ``Workspace `<uuid>` not found.`` accompanies a 404 `not_found_error` from the Claude API and identifies the workspace by UUID rather than by the `wrkspc_` ID sent in the `anthropic-workspace-id` header. "Not found" is broader than it sounds. The workspace may not exist, but the same text appears when the Developer API key works only in a different workspace, or when the key is scoped to the organization and its owner can't access the workspace that was named.